# Questions about credentials and Code Mode

Code Mode is an experimental Claude Code feature, off by default, that has Claude write JavaScript to make tool calls. Several reasons it fails to start trace back to how you sign in or connect.

**What does `it doesn't work with an API key helper` ask me to remove?**
Remove three things: `apiKeyHelper`, `ANTHROPIC_AUTH_TOKEN`, and any `Authorization` or `X-Api-Key` header inside `ANTHROPIC_CUSTOM_HEADERS`. Then authenticate by signing in or by setting `ANTHROPIC_API_KEY`.

**Must I unset `HTTPS_PROXY` for `it isn't offered yet through a gateway or proxy`?**
No. Remove the gateway's settings and key and connect directly. If your administrator set up the gateway, you need it, or you use Claude for Government, turn off Code Mode instead to stop seeing the line.

**I signed in to a Claude apps gateway. Is removing its settings and key enough?**
No. Clear its entries from your user settings as well, and run `/logout`.

**How do I handle `couldn't read your organization's settings or policy`?**
Start again first. An Enterprise Admin Console sign-in that ended needs `claude auth login`, where you select your organization. Should the reason stay on a network that blocks `api.anthropic.com`, ask your administrator to allow the host.

**Is there another route on a cloud provider?**
Yes, provided that you don't use the Enterprise Admin Console sign-in. Unset `ANTHROPIC_API_KEY` and run `claude auth logout`.

**What do the logout commands remove besides my sign-in?**
Both `/logout` and `claude auth logout` remove saved MCP server logins and plugin secrets.